**`client.beta.sessions.threads` (Anthropic Python SDK)**

`client.beta.sessions.threads` gives access to the threads of a Managed Agents session in the Anthropic Python SDK's beta namespace. It offers `retrieve(thread_id, *, session_id)`, `list(session_id, **params)` and `archive(thread_id, *, session_id)`, which call routes under `/v1/sessions/{session_id}/threads`. A thread is represented by `BetaManagedAgentsSessionThread`: `retrieve` and `archive` return one, and `list` returns a `SyncPageCursor` of them. No `create`, `update` or `delete` method is listed for threads.

```python
# client: Anthropic Python SDK client; params: request parameters
threads = client.beta.sessions.threads.list(session_id, **params)
thread = client.beta.sessions.threads.retrieve(thread_id, session_id=session_id)
client.beta.sessions.threads.archive(thread_id, session_id=session_id)
```